Walking past a desk, Renée sees Claude Code running commands with permission checks bypassed, and later finds long lists of self-granted approvals in developers' own configuration. As the administrator, she can address both in Claude Code managed settings:

```json
{
  "permissions": {
    "disableBypassPermissionsMode": "disable"
  },
  "allowManagedPermissionRulesOnly": true
}
```

Placement matters. `disableBypassPermissionsMode` goes inside the `permissions` object and takes the string `"disable"`; it removes the bypass-permissions mode from every session. `allowManagedPermissionRulesOnly` is a top-level key, a sibling of `permissions`, and setting it to `true` limits which permission rules from user, project, and local settings apply. Renée deploys the JSON as `managed-settings.json`, through MDM, or through server-managed settings, and every machine or account it reaches receives both restrictions.